**About to add a "next call is your last" notice to our Claude agent loop. Anything to verify before I ship it?**

Yes: how your target model treats text that your harness (the code running the loop) inserts. Some Claude models read harness text placed inside a tool result, or straight after one, as a possible prompt injection, meaning an instruction smuggled in through content. Your notice is a signal, a limit the model sees but nothing enforces, and the same check applies before any signal, including a display of elapsed time. Because the behavior differs between models, read the migration notes for the specific model you call through the Claude API first. Then run your eval, since pressure to finish can cost quality.